# The Tamberwick Home exercise: an audit and one measured change

Tamberwick Home is an invented appliance retailer whose support agent serves as the practice system in anthropics/single-agent-loop-kit. The agent, kept in `app/`, is a router that sits in front of six specialist subagents. The file `examples/support-desk/RUNBOOK.md` sets Claude Code three jobs on it: audit the system, fold one subagent, and show the numbers from before and after.

The work is driven by the single-agent-loop skill, which the runbook's prompt locates at `../../skill`. Step 0 of the skill is the audit. Step 1 establishes a baseline with the eval already in the folder, and Claude Code runs `python3 evals/run_eval.py --variant baseline --reps 2` only after the user has accepted a token estimate. The fold is done with step 3 and is applied to the `returns` subagent. The changed system runs as variant v1 with the same number of reps, and Claude Code then compares v1 with the baseline.

That fold takes place on a new git branch that can be thrown away. For this reason the runbook has the user initialise the folder as a repository beforehand, unless the kit is already a git checkout:

```bash
git init && git add -A && git commit -m "Starting point"
```

The folder also contains reference material that the prompt tells Claude Code not to open until told to: `ANSWER-KEY.md`, `single_loop/` and `example-run/`. When the session has finished, the user opens `ANSWER-KEY.md` to check the audit's verdicts. For comparison, `example-run/` records the plan, results and traces from one real run of the same prompt. Its subfolder `example-run/as-tool/` documents a second run in which the single change was the `diagnostics` subagent called as a tool.